**A house naming convention that collides with the platform**

At an antiques marketplace, developers prefix in-house tools with a short form of "antique", so the appraisal agent has a custom tool called `ant__lookup_maker`. After the upgrade from 0.17.0, that agent can't open any session.

Self-hosted Claude Managed Agents releases after 0.17.0 stopped allowing custom tool names that start with `ant__`, and an agent with such a tool can't start sessions. The repair has three parts:

1. Create a new agent version in which the tool has another name, such as `lookup_maker`.
2. Point clients, and any coordinator that delegates to the agent, to that new version.
3. Keep client code answering to both `ant__lookup_maker` and `lookup_maker` until existing sessions end.

Only after those sessions finish can the old name be dropped from the client.